`transcripts/flagged/` is the shortest-lived prefix in an Amazon S3 Case bucket for Enterprise Frontier Safeguards (beta). It holds a Transcript of each message in a Safety Case, Anthropic's request that your team investigate messages, and those Transcripts expire after up to 30 days. Copy any Transcript you need beyond that to other storage. The other three prefixes, `review-cases/`, `review-notices/` and `review-responses/`, keep their files for 2,555 days by default, which is about 7 years.